**"The project's environment was removed" and "Setup script failed"**

These two messages in a Claude Code project both concern the environment that cloud threads (task sessions) run in. For "The project's environment was removed", choose a different environment in **Project settings > Environment**; new threads pick up the change. For "Setup script failed", fix the script in the environment, then ask Claude in the project conversation to run the task in a new thread, which makes the script run again. Projects are in public beta on Pro, Max, Ultra, Team, and Enterprise plans.